A developer wants a competitor-price report produced every morning. His Python code already creates agents and sessions without trouble, yet the call for setting up the recurring run fails because the client has no such attribute.

Recurring runs in Claude Managed Agents, Anthropic's hosted agent service, use deployments, which are newer than the rest of the Managed Agents surface. An installed CLI or SDK may lack `ant beta:deployments`, `client.beta.deployments` or `client.beta.deployment_runs`. He can test the `ant` CLI with `ant beta:deployments --help`, and the Python SDK with:

```python
hasattr(client.beta, "deployments")
```

If support is missing, he sends raw HTTP to `POST /v1/deployments` with the `managed-agents-2026-04-01` beta header. An upgrade note beside that request marks which parts simplify to SDK calls once a newer version is installed.